Scope is the property of a Developer API key that decides whether Claude API requests need the `anthropic-workspace-id` header. For a key scoped to the organization, the header is mandatory on each Claude API request. For a key scoped to one workspace, it may be left out, and if it is sent it must name that key's own workspace. Admin API requests refuse the header, so omit it from them.